Break reminders (a nudge after a set amount of daily time with Claude) and quiet hours (light friction during reserved time windows) are configured in Claude on the web or in Claude Desktop. After they are set, they apply across the web, Claude Desktop, and Claude Mobile. Both controls are in beta on the Free, Pro, Max, and Ultra plans.